**Troubleshooting: no completion badge for AI Fluency for Small Businesses**

*Symptom.* You have worked through the Claude Academy course AI Fluency for Small Businesses, but you see no completion badge and have no verifiable link to share.

*First check: did you take the final quiz?* The badge is added once you pass the course's final quiz. If you have not taken that quiz yet, you have not met the condition.

*Second check: what was your score?* Passing requires 80% or higher. A result below 80% is not a pass.

*Third check: where are you looking?* After a pass, the completion badge goes to your account. That is where you view it and where you share its verifiable link.

*If the score was too low, find the topic that gave you trouble.* The quiz revisits a defined set of course topics, so the gap is likely to be in one of these:

- the 4D Framework, which is the framework the course works with, and its loops;
- how the course applies them to research;
- how it applies them to business data;
- how it applies them to everyday workflows;
- what the course advises on AI use policies.

Use this list to decide which parts of AI Fluency for Small Businesses to reread.